**Q: Which npm and NuGet-style `dotnet` packages give me the Google Cloud client for Claude? And is the class name identical in both?**

Each language has a dedicated Vertex package for Claude Models on Google Cloud (Google managed), and the class names differ slightly.

In TypeScript, the client is `AnthropicVertex`, installed with:

```bash
npm install @anthropic-ai/vertex-sdk
```

In C#, the client is `AnthropicVertexClient`, with a `Client` suffix that the TypeScript name lacks:

```bash
dotnet add package Anthropic.Vertex
```

Both clients authenticate with Application Default Credentials, which might require running `gcloud auth application-default login`. They also handle the request differences for you, placing your `model` value in the Agent Platform endpoint URL and setting `anthropic_version`.